**The Claude GitHub App and GitHub triggers**

The Claude GitHub App must be installed on any repository that a Claude Code cloud scheduled task (formerly a routine, in research preview) subscribes to with a GitHub trigger. The requirement holds whether the trigger is configured from the web or from the CLI. The web UI prompts you to install the app when it's missing. Running `/web-setup` in the CLI is not a substitute: it grants repository access for cloning, but it does not install the app and does not enable webhook delivery.